A developer advocate is preparing a talk and expects the question, "Why did the Model Context Protocol (MCP) need rules for retiring things?" She wants the actual reasons instead of her own guesses.

SEP-2596, the MCP feature lifecycle and deprecation policy created on 2026-04-17, gave them. Implementers could not tell whether "deprecated" and "soft-deprecated" meant different things, or how long either state lasted before removal. Proposals open at the time would each have retired existing surface area with no process to follow. Examples were consolidating `Resource` and `ResourceTemplate` (#1540) and deprecating roots, sampling, and logging (SEP-2577).

At their April 1, 2026 meeting, the MCP Core Maintainers agreed that MCP needed "a formal versioning status and a defined deprecation cycle", with "direction agreed, mechanics TBD." SEP-2596 proposed those mechanics. Her slides should date these proposals as open in April 2026 and point to the current MCP specification for authoritative requirements.